**Q: Newbie question, sorry! For MCP webhooks, does my client app itself have to be the thing that receives the POSTs? I assumed the callback URL had to point straight at it.**

It doesn't have to. The Model Context Protocol (MCP) Events extension (SEP-3415, created 2026-10-05, status Final) lets the callback URL, which the client passes as `delivery.url` in `events/subscribe`, point at something other than the client.

A common deployment puts a forward proxy in the middle. The upstream system produces an event, the MCP server sends the webhook POST to the proxy, and the proxy serves the events to clients by poll or push. How the webhook endpoint hands an event to the client is implementation-defined, so the forward proxy is one option and not a requirement.